Anthropic's Claude for Financial Advisors webinar of October 20, 2026 had an announced agenda that included data handling and admin controls. On data, it was to cover how client data and PII (personally identifiable information) are handled in Cowork and through connectors, including retention, model training and Anthropic's access to customer data. On controls, it was to cover what admins have available for connectors and plugins: read versus write access, permissions, and how to revoke them.